**What decides a Claude subscriber's tax jurisdiction**

Tax jurisdiction is the location whose tax rules govern a purchase, and a subscriber adding a Tax or VAT ID to a paid Claude account may wonder how it is decided. The answer lies in one piece of billing information that the subscriber provides. Anyone who wants to know which jurisdiction their Claude subscription falls under should check that detail, which is the billing address.